Hunting for pod names one at a time is how a fishery co-op's developer has been reading logs whenever Claude fails to return catch records from their Kubernetes cluster. A Helm install of a Claude Enterprise MCP tunnel needs no pod names. Its diagnostic commands run in the `mcp-tunnel` namespace, select pods by the label `app.kubernetes.io/component=gateway`, and choose a log with `-c tunnel-client` or `-c mcp-proxy`:

```bash
kubectl -n mcp-tunnel logs -l app.kubernetes.io/component=gateway -c tunnel-client --prefix --tail=-1 --since=15m
kubectl -n mcp-tunnel logs -l app.kubernetes.io/component=gateway -c mcp-proxy --prefix --tail=-1 --since=15m
```

The first command covers the tunnel client, which connects to Anthropic, and the second covers the proxy, which routes requests to the catch-records MCP server. If the co-op gave its install another name, that name takes the place of `mcp-tunnel` in every step and command. Research preview tunnels need release 3.0.0 or later for these checks.